After a document is chunked and before its chunks go into the retriever database, there is a point where a retrieval-augmented generation (RAG) pipeline can enrich them. At that point you ask Claude to write context for every chunk, so that each one is "situated" within the larger document it belongs to. Because the work happens ahead of storage, it counts as pre-processing. Claude Academy's "Claude with Amazon Bedrock" course calls this step contextual retrieval.